Anthropic's Verification Portal has two jobs for organizations that use Claude. It takes requests for Anthropic's programs, such as the Cyber Verification Program, and it is the usual starting point for creating a linked cloud account, which is a cloud account that you've proved you administer. To begin, you enter the ID of the AWS account, Google Cloud project, or Azure subscription. An admin of that account then runs a short setup in your cloud, and the portal checks the result.